The thinking configuration's `display` field decides whether `thinking` blocks from Claude Sonnet 5.6 carry readable text in the Messages API. Left at its default, each block arrives with a signature and no text, which hides the model's reasoning and the progress updates it writes between tool calls. Two values bring text back: `"summarized"` and `"updates"`, the second of which needs the `thinking-display-updates-2026-08-18` beta header. The field is spelled `display_` in the Ruby SDK and `Display` in the C# and Go SDKs.

```python
client.messages.create(
    model="claude-sonnet-5-6",
    max_tokens=16000,
    thinking={"type": "adaptive", "display": "summarized"},
    messages=[{"role": "user", "content": "..."}],
)
```